**`error.details.error_code` in Revoke API Key responses**

`error.details.error_code` is the location in the response body where the Claude API's beta Revoke API Key endpoint (`POST /v1/organizations/api_keys/{api_key_id}/revoke`) reports a specific error code. The path runs from `error` to `details` to `error_code`. For this endpoint, which permanently turns off an API key, the listed values are `api_key_requester_unconfirmed` and `sandbox_egress_restricted`, both sent with HTTP status 403.